The `content` array of a Claude API response is the unit to resend during tool use. It goes into `messages` as one assistant message, with nothing changed. Doing so satisfies a requirement: any request that returns tool results has to contain all the thinking blocks (Claude's reasoning) from the turn in progress. That requirement extends to `redacted_thinking` blocks, which hold encrypted data and no text, so they travel back together with the ordinary `thinking` blocks.